`stream.attachVideo` and `stream.detachVideo` are the two Zoom Video SDK calls inside the `peer-video-state-change` handler that the Zoom plugin's framework-integrations guide recommends. If `action` equals `'Start'`, `attachVideo` is awaited with the user's ID and `VideoQuality.Video_360P`, and the element it returns is appended to a container. Any other action leads to `detachVideo` for that user.

```typescript
if (action === 'Start') {
  const el = await stream.attachVideo(userId, VideoQuality.Video_360P);
  container.appendChild(el);
} else {
  await stream.detachVideo(userId);
}
```